**Walkthrough: one question in the CopilotKit finance assistant**

Suppose a user of the CopilotKit (AG-UI) quickstart types a question about last month's spending. The app is a personal finance assistant built on Claude Managed Agents, a beta feature, and the path of that question shows which component does what.

*The thread finds its session.* The question is typed in a CopilotKit chat thread. The AG-UI adapter for Claude Managed Agents maps every chat thread to a managed session, which is a running agent instance within an environment.

*The platform prepares and reasons.* When a session is sent a user event, Claude Managed Agents provisions a sandbox, built as the environment configuration specifies. It then runs the agent loop, where Claude determines from the message which tools the task calls for.

*The answer arrives gradually.* The adapter streams the reply token by token, so the text builds up in the chat as it is produced.

*A chart can join the text.* This quickstart includes custom tools that render interactive charts inline in the conversation, so a visual answer appears in the thread itself.

The steps fall on two sides of a line that any complete chat application on Claude Managed Agents can follow. Running the agent loop, holding the transcript, executing tools in a sandbox and emitting events are the server-side session's duties. Rendering the chat surface and the streamed events is the framework's duty, and here the framework is CopilotKit. The code is in `managed-agents/copilot-kit-ag-ui` in the `anthropics/claude-quickstarts` GitHub repository.